**My design has a big greasy patch right where it binds the target. I assume Binder Gauntlet treats that differently from a patch on the opposite face?**

It does. The developability reference of Anthropic's Binder Gauntlet skill runs both hydrophobic calculations, the patch area and the per-residue SAP-like score of exposed hydrophobicity, twice. One run covers interface residues, those within 4–5 Å of the target in the complex, and the other covers the non-interface surface. The interface is allowed to be hydrophobic, whereas a large hydrophobic patch on the free surface is the flag for aggregation and non-specificity. The interface hydrophobic fraction is reported too, and the reference notes that BindCraft keeps binder surface hydrophobicity below 35%.